**Q: When a health team in Burkina Faso wants the International Rescue Committee's dashboard changed, someone local edits it just by describing the change in ordinary language, don't they?**

That's correct. Banny Attiey, a Measurement Advisor at the International Rescue Committee (IRC), serves as the local measurement focal point in Burkina Faso and updates the Claude-built dashboard in natural language as health facility teams request changes. Attiey said the team was able to steer the data presentation in the desired direction without needing any special expertise, and called this "a step forward in real-time support for decision making." The dashboard came out of the IRC's Claude Enterprise pilot.